**A permission rule that has no effect**

Two kinds of mistake are worth checking when a Claude Code permission rule seems to do nothing. The tool name may be misspelled, in which case Claude Code warns `matches no tool · check for typos` or `matches no known tool — check for typos`. The rule's syntax may instead be malformed, so that it gets skipped, and then the configuration warning is `Invalid permission rule "..." was skipped: Malformed Tool(content) rule`.